"Deploying Claude Enterprise with confidence: The five decisions that shape your rollout" is a Claude Academy course of 14 lessons and 1 quiz that takes 2.5 hours. In it, an organization makes the five decisions that shape how Claude works for it: Structure & Identity, Access, Governance, Spend and Visibility. Those decisions are recorded in a rollout plan that the learner keeps.